An operator who deploys the Claude Enterprise MCP tunnel stack with Argo CD or `kubectl apply` won't find separate directions for every setting. Unless a configuration instruction calls out one of those tools by name, the right ones to follow are those for Helm. Whichever deployment method is in use, a new value doesn't reach a stack that is already running just because the file was saved. The operator finishes each edit by applying the change.